**Q: Which drug classes does the anthropics/healthcare protocol skill flag as prohibited alongside the study intervention, and are there carve-outs?**

Anthropic's clinical-trial-protocol skill gives four examples of prohibited concomitant medications for protocol Section 6.6, and three of them carry conditions:

- Other investigational agents.
- Chemotherapy, unless it is specified as a combination.
- Immunosuppressive agents, with exceptions to be specified for managing immune-related adverse events.
- Strong CYP450 inhibitors or inducers, if drug-drug interactions are expected.

These are examples, and the skill leaves a placeholder for listing the specific drugs relevant to the intervention being studied. If a prohibited drug was taken previously, the protocol should specify a washout period, meaning time off the drug, before enrollment.